**Q: I've shipped plenty of LLM agents, and I expect a model to start from scratch after every tool result. Can a Claude agent do better?**

It can. Combine Claude's thinking with tool use, and the agent can reason between tool calls and keep its reasoning from one turn to the next. Anthropic demonstrates the pattern in an example called "Build an agent that thinks across tool calls," which builds a small inventory agent.

Your loop has to send each assistant turn back exactly as it came, with thinking blocks, `redacted_thinking` blocks and complete signatures. Two caveats apply. Which earlier thinking blocks are kept depends on the Claude model. And with adaptive thinking, Claude skips thinking on requests it can answer directly, so don't require a block in every response: no effort level guarantees one.